Cowork on claude.ai web or mobile and Claude Tag in Slack have one thing in common: their sessions execute away from the user's own computer. The usual host is an environment that Anthropic manages in the cloud, though Claude Tag work may be placed on a self-hosted runner pool. In responses, the `product_surface` field reads `cowork_remote` for the first kind and `claude_tag` for the second. The Compliance API, whose session endpoints serve Claude Enterprise organizations only and cover some products in beta, calls both kinds remote sessions.